**Forum thread: "Test setup passed. Are my hand-made roles correct?"**

**Question.** I built the S3 bucket, KMS key and IAM roles for Enterprise Frontier Safeguards (EFS) customer-owned storage using the **Your own tooling** option. **Test setup** in the Claude Console passed. Can I treat the role policies as verified and tidy them up later?

**Accepted answer.** No on both counts. EFS is in beta, and here is how its Amazon S3 setup works.

**Test setup** never reads a role's permissions or its trust policy (the policy stating who may assume the role). A pass therefore doesn't show that your policies match the CloudFormation template. Compare every role with the template yourself, expecting only these differences:

- In the trust policy, which you copy whole, the external ID is the value that **Your own tooling** displays. Nothing else changes.
- In the permissions, template references become your own values, including your region and your KMS key's ARN. The permissions for `transcripts` and `review` are in `TranscriptsRolePolicy` and `ReviewRolePolicy`.

Tidying later is ruled out as well. Once the bucket and roles exist, leave the bucket, its bucket policy, the KMS key's policy and the roles untouched. Setting `ReviewExpiryDays` is the one permitted change, and Anthropic's checks fail if they find any other.

**Follow-up.** We have two Anthropic organizations. Does it matter which one I connect from?

**Reply.** It does. The roles accept a single organization's ID, so sign in to the one whose workspaces will use the bucket. Go to Data retention, select **Organization**, and look under **Storage destinations**, where each destination is the Console's record of a bucket. **Connect storage** begins the dialog and **Finish setup** picks it up again.